A coding agent nudges Claude after every tool run: "run the tests before declaring the task finished." Its author adds the nudge, removes it on the following request to keep history tidy, and prefers to ship without beta headers. The removal costs cache hits, because Claude API prompt caching depends on an unchanged prefix and content after a deleted block no longer matches.

The API's turn-scoped system message, marked `clear_at: "next_user_message"`, needs the `mid-conversation-system-clear-at-2026-08-21` beta. Without that beta, put the reminder in a text block after the `tool_result` blocks (the blocks returning tool output) in the user message:

```json
{"type": "text", "text": "Run the tests before declaring the task finished."}
```

Then leave it there. Every earlier copy stays in the history, so each request's prompt reappears unchanged at the start of the next.